**Correcting Claude Tag in a thread**

Claude Tag accepts corrections to a chart it has posted through replies in the same thread. The reply can come from anyone on the team, not only from the person who first asked for the number. After a teammate explains how the metric should be counted, Claude Tag redraws the chart on the basis of that correction. To have the correction apply from now on, ask Claude Tag to remember it for the channel.